**`/code-review` flags in Claude Code**

`/code-review`, the Claude Code skill that reviews code for correctness bugs, takes flags that act on its findings. `--fix` has Claude apply the findings. `--comment` posts them on the GitHub PR or GitLab merge request. The skill also accepts `--include-nits`, `--include-pre-existing`, and `--max-findings`, whose value is a number `n`, `all`, or `default`.

```
/code-review --fix
/code-review --comment 1234
```